**Nested `.claude/skills` directories in Claude Code**

Nested `.claude/skills` directories became a source of skills in Claude Code 2.1.6, released January 13, 2026. The release added automatic discovery of the skills in such directories. Discovery applied when working with files in subdirectories, so skills placed below the top level of a project could be found automatically.